`CLAUDE.md` and `REVIEW.md` have different jobs for Code Review, Claude Code's pull request review feature. `CLAUDE.md` contains project instructions, and Claude Code reads it for every task, including reviews. `REVIEW.md` contains instructions for reviews only: what the team wants flagged, which severity applies, and what to skip. Limit `REVIEW.md` to instructions that change how a review behaves, and leave general project context in `CLAUDE.md`.